**No `err` on this line: creating the Go tool runner**

Go habit suggests writing `runner, err :=` for a constructor, but the Anthropic Go SDK's beta tool runner is created with one variable on the left, because nothing except the runner comes back:

```go
runner := client.Beta.Messages.NewToolRunner([]anthropic.BetaTool{trainTool}, runnerParams)
```

Above, `trainTool` is a runner tool and `runnerParams` is an `anthropic.BetaToolRunnerParams`. The error check belongs to the later call that runs the loop, for example `runner.RunToCompletion(ctx)`. The constructor is reached through the beta namespace as `client.Beta.Messages.NewToolRunner`.